Samuel, a backend developer, finishes moving to a new laptop and notices that the coding session for his payments repository isn't in the list. The session ran locally in a folder he chose.

A Code session in Claude Desktop on third-party (3P) needs its folder copied to the new device and trusted there before the import. Samuel copies and trusts the repository's folder, imports the same export file again, and clicks **Import as my own**. On Claude Desktop 5.1231.0 and later, the import's last screen shows the folders he still has to copy and trust under **Folders with Code sessions not imported yet**.

These steps don't recover a session that ran on an SSH host or in Windows Subsystem for Linux (WSL), because those sessions don't move with an export.